`name` and `model` are mandatory on every agent in Claude Managed Agents (beta). An update may swap either one for a new value, but it can't clear them. The `system` field, which holds the system prompt and is written `system_` in the Ruby SDK, is likewise replaced by whatever value the update sends, and so is `description`. Those two fields can be cleared as well, by passing `null`.